A student writing his first C++ video project wonders when to fetch the object that sends messages, and how to avoid using a pointer that might be empty. The `CommandHandler` class in the Zoom plugin's Windows example for the Zoom Video SDK, in Anthropic's knowledge-work-plugins repository, fetches it lazily. Its `IZoomVideoSDKCmdChannel*`, the command channel for custom data between participants, starts as null. The first time the class sends, it calls `getCmdChannel()` on the `IZoomVideoSDK` held in `m_sdk`. If the channel is still null afterwards, the method returns false instead of sending. `SendToUser` adds one more guard and returns false when the target user is null.

```cpp
if (!user) return false;

if (!m_cmdChannel) {
    m_cmdChannel = m_sdk->getCmdChannel();
}

if (!m_cmdChannel) {
    return false;
}
```

`SendToAll` does the same channel check and prints "Command channel not available" before returning false.